Data analysis and report generation (60%) and internal process automation (48%) ranked among the highest-impact uses of AI agents beyond engineering, according to technical leaders surveyed in late 2025. Looking to the year ahead, 56% of organizations planned to put agents in place for research and reporting. Anthropic and Material ran the survey, and the results are in The 2026 State of AI Agents Report.